**Q: Can our API team's Console org use the same single sign-on as the people on claude.ai?**

Yes, if both organizations are linked under the same parent organization. A parent organization is a container that normally comes with Claude Enterprise, and it holds linked organizations of either kind: Claude Console organizations, which are for building with the Claude API, and Claude Enterprise organizations, which are for Claude apps such as claude.ai. Single sign-on is set up on the parent, and that one setup serves every organization linked to it.

Check whether your API team's organization is actually linked, though. A Claude Console organization does not require a parent and can stand alone.